`k12-lesson-differentiation`, a Claude for Teachers skill, includes instructions for keeping the teacher informed. Once the teacher has answered the draft offer and the path is set, Claude is to say in one or two sentences what it is about to do. The skill's example reads: "I'll read your lesson, ground it in the standard and curriculum materials, design the three tiers, and build the worksheets." If a task-list or to-do tool is available, Claude must also outline the skill's steps there.